**What "read-only" shows a freelancer**

A greeting-card company hires a freelance designer to restyle the admin panel of its verse-writing agent. The lead developer plans to hand over read-only access and assumes the freelancer will see names and IDs, not what was said in each run.

That assumption is wrong on Claude Models on Google Cloud (Anthropic managed). The read-only predefined role, `roles/claude.viewer`, holds every `get` and `list` permission on workspace resources, and `sessions.get` is one of them. This permission authorizes reading a session, its event history, its event stream, its resources and its threads. A Viewer can therefore read the full event history of every session, for example through `GET /v1/sessions/{session_id}/events`.

The role does block changes: sending events needs `sessions.update`, which Viewers lack. The lead should grant the role on the Google Cloud project only if the freelancer is meant to see session content.